Olek's research agent calls tools for a long time, and his code had the SDK summarise the conversation once it grew past 100,000 tokens. Moving the Anthropic Python SDK from `0.x` to v1, he finds that option gone.

Version 1 removed client-side compaction from the tool runner, meaning the `compaction_control=` argument and the `CompactionControl` dict. Server-side compaction replaces it and summarises the conversation inside the API, without an extra client round-trip. It is configured through `context_management` with the beta `compact-2026-01-12`:

```python
runner = client.beta.messages.tool_runner(
    ...,
    betas=["compact-2026-01-12"],
    context_management={
        "edits": [
            {"type": "compact_20260112", "trigger": {"type": "input_tokens", "value": 100_000}}
        ]
    },
)
```

The trigger `value` takes over from his old `context_token_threshold`. It must be at least 50,000 tokens, so Olek's 100,000 is valid. Other options include `pause_after_compaction` and custom `instructions`.